**Questions and answers on the Zoom plugin's Mail reference**

*What is `references/mail.md`?*
It is a reference file in the rest-api skill of the Zoom plugin, a partner-built Claude plugin found in Anthropic's knowledge-work-plugins GitHub repository. The file inventories the endpoints of the Zoom Mail API and mirrors the official OpenAPI document that Zoom API Hub provides for Mail.

*Which scopes does a Mail call need?*
The file's tables give methods, paths, summaries and operation IDs, and it points elsewhere for scopes. It warns that scope names are set per operation and are frequently granular, and it says to check the operation's API Hub page for the exact scopes before implementation.

*Can several emails be handled in one operation?*
Yes. POST `/emails/mailboxes/{email}/messages/batchDelete` deletes the specified emails as a batch (`batch_delete_emails`), and POST `/emails/mailboxes/{email}/messages/batchModify` modifies them as a batch (`batch_modify_emails`).

*How is delegate access to a mailbox granted and taken away?*
New access is granted with POST `/emails/mailboxes/{email}/settings/delegates` (`grant_mailbox_delegate`). Existing access is revoked with DELETE `/emails/mailboxes/{email}/settings/delegates/{delegateEmail}` (`revoke_mailbox_delegate`).

*How are current delegates looked up?*
The same two paths answer GET. The shorter one lists the delegates on the mailbox (`list_mailbox_delegates`), and the one ending in `{delegateEmail}` returns the specified delegate (`get_mailbox_delegate`). Because scopes are defined per operation, each of these four delegate calls should be checked on its own API Hub page.